For a design review, the architect of a legal-citation checker has to put three data arrangements on one slide, showing which models each allows, who monitors traffic and where safety records end up. Claude Platform's options line up this way.

- **Enterprise Frontier Safeguards (EFS)**, in beta for eligible organizations, is Zero Data Retention (ZDR). It offers Claude's most capable models with automated safety monitoring run by Anthropic. Sealed Safety Data (encrypted prompts, responses and model reasoning) is stored in the customer's bucket, in the customer's cloud account.
- **Anthropic managed** is the default. The models and the Anthropic-run automated monitoring match EFS, but Sealed Safety Data lives in Anthropic-managed storage.
- **Legacy ZDR** has limited model and capability access. It has no automated safety monitoring, and Sealed Safety Data is not retained.

If the checker needs both ZDR and the most capable models without Legacy ZDR's limits, EFS is the fit.